The Primary Owner of a Claude Team or Enterprise organization does not have to be a person's own account. A service account, meaning an account that isn't tied to an individual user, is allowed to hold the role. The usual rules still apply: the organization has only one Primary Owner, and the seat uses one of the plan's licenses.